`StreamEvents`, in the Go SDK's `client.Beta.Sessions.Events` namespace, is the first call a client makes when it reconnects to a Claude Managed Agents session. It takes the context, the session ID and an `anthropic.BetaSessionEventStreamParams` value, and the line after it defers `stream.Close()`. Because this call precedes the history listing, the stream is open and buffering for as long as the past events are being read.

```go
stream := client.Beta.Sessions.Events.StreamEvents(ctx, session.ID, anthropic.BetaSessionEventStreamParams{})
defer stream.Close()

// Stream is open and buffering. List history before tailing live.
history := client.Beta.Sessions.Events.ListAutoPaging(ctx, session.ID, anthropic.BetaSessionEventListParams{})
```